Ibrahim always types `DOCS` when the `issue-tracker` MCP server asks for a project key in Claude Code. He wants that automated on his Linux machine, but the server raises other forms too, and a blanket answer would be wrong for those.

A bash Elicitation hook can answer exactly one form. Claude Code runs this hook when an MCP server requests user input mid-task and passes the request as JSON on stdin. The script uses `jq` to list the field names in `requested_schema`, and accepts only when `project_key` is the single field:

```bash
#!/bin/bash
input=$(cat)
fields=$(jq -c '.requested_schema.properties // {} | keys' <<<"$input")

if [ "$fields" = '["project_key"]' ]; then
  jq -n '{hookSpecificOutput: {hookEventName: "Elicitation", action: "accept", content: {project_key: "DOCS"}}}'
fi
```

For any other request the script prints nothing, so the dialog appears and Ibrahim answers it himself.